An operations manager for a chain of bakeries is opening shops in two new cities. His team tracks how AI answers describe the business, and the tracking setup now needs new places, new subjects, new questions and updated statements about the brand. He would like to make these changes while working in Claude.

Workspace management in the AthenaHQ plugin for Claude handles this kind of upkeep. AthenaHQ is a platform for measuring and improving how brands appear across AI answer engines, and authorized users can manage their AthenaHQ workspace from Claude. The plugin lets them create and manage prompts, topics, locations, tags, saved views, brand facts, content pillars and tracked URLs. For the bakery expansion, the listed tools include `create_location`, `create_topic`, `create_prompts` and `add_brand_facts`. His changes are limited to the organization and websites available to his authenticated AthenaHQ account.